**A password reset in French from one of our biggest accounts, and the same request in English from a trial user. Must a Claude-based router send both to the same place?**

Not necessarily. The two tickets share a user intent, meaning what the customer wants done, and Anthropic's example categories put that intent under account management. Intent is only one input to support ticket routing with Claude, though. Urgency, customer type, service level agreements (SLAs) or language might also influence both the destination and the priority. Your pair differs in customer type and language, and perhaps in SLA, so different handling could be justified. Consider these other criteria while you build the automated system, alongside the intent categories.